Examples in a prompt help reduce Claude's misinterpretation of instructions. The Claude documentation that served as the knowledge base for the Claude Cookbook guide "Retrieval augmented generation" (July 2, 2024) gave this as a key benefit of using them. In the guide's recorded evaluation, an answer generated by Claude 3 Haiku made this point and also mentioned enforcing uniform structure and style. The Claude 3.5 Sonnet judge marked it correct, treating reduced misinterpretation as the fundamental benefit and the rest as added detail.